The cold-start interview skill in Anthropic's legal-clinic plugin has an instruction for clinics that fall outside its standard practice categories. Its examples are international human rights, tribal court, military justice, environmental justice, entrepreneurship/transactional, appellate-only and mediation/restorative-justice clinics. Claude is told to invite the professor to describe the clinic in their own words, build the profile from that description, and flag which template fields were filled, adapted or left empty. The skill gives this reason: "A profile built from a forced fit is worse than a sparse profile built from what's actually true."